**Update Federation Rule: what a successful call returns**

Update Federation Rule is the Claude API endpoint `POST /v1/organizations/federation_rules/{federation_rule_id}`, which partially updates a federation rule. On success it answers with HTTP 200 and a JSON `FederationRule` object, the authorization rule that binds an external OIDC identity to Anthropic. The request needs an OAuth access token with the `org:admin` scope, and Admin API keys are not accepted.

```bash
curl https://api.anthropic.com/v1/organizations/federation_rules/$FEDERATION_RULE_ID \
    -H 'Content-Type: application/json' \
    -H 'anthropic-version: 2026-10-21' \
    -H "Authorization: Bearer $ANTHROPIC_API_KEY" \
    -d '{}'
```